A hobbyist's garden planner lets Claude read a notes file through a Python script. The function body is just `return open(path).read()`, so a missing file crashes it and Claude is left to work out a recovery. The script is bundled in an Agent Skill (a `SKILL.md` instruction file plus supporting files), where the guideline is "solve, don't defer": scripts handle error conditions themselves.

```python
def process_file(path):
    """Process a file, creating it if it doesn't exist."""
    try:
        with open(path) as f:
            return f.read()
    except FileNotFoundError:
        print(f"File {path} not found, creating default")
        with open(path, "w") as f:
            f.write("")
        return ""
    except PermissionError:
        print(f"Cannot access {path}, using default")
        return ""
```

On `FileNotFoundError`, the function prints a message, creates the file with default (here empty) content and returns `""`. On `PermissionError`, it prints a message and returns a default instead of failing.